**Q: Was Sonnet 3.5 the turning point for Vambe? I remember something about "discovering fire."**

That's correct. Vambe, a Chilean conversational AI startup, had built its product vision around function calling, meaning AI agents that execute actions and do not just reply to messages. Co-founder Diego Chahuán said of Sonnet 3.5's launch: "From the very first moment we tried it, it felt like discovering fire." According to the Claude Platform case study, the team could then chain multiple API calls together, handle edge cases it had written off as impossible, and trust the AI to process payments or book appointments without human verification at every step. At the time of the case study, Vambe's developers were using Claude Opus 4.5 and Claude Code.